**`usage` on a `$.model.complete` result (Claude Code mods API)**

`usage` is an object on the result of `$.model.complete`, the method a Claude Code mod calls to send its own prompt to a model. It carries the Claude API's prompt cache fields. `usage.cache_creation_input_tokens` is the number of tokens this call wrote to the cache, and `usage.cache_read_input_tokens` is the number it read back. With caching working, the first call shows a write, and subsequent calls inside the TTL (the cache entry's lifetime) show reads.

```javascript
const r = await $.model.complete({
  model: 'haiku',
  prompt: [{ text: RULES, cache: true }, { text: e.args }],
})
$.ui.log('read: ' + r.usage.cache_read_input_tokens)
```

`RULES` is your own string. The array form of `prompt` needs Claude Code v2.1.292 or later.